`rewindFiles(userMessageId, options?)` belongs to the `Query` object returned by `query()` in the TypeScript Agent SDK. Given the ID of a user message, it restores files to the state they were in at that message. Passing `{ dryRun: true }` as the second argument previews the changes. The method depends on file checkpointing, so the query must be started with the option `enableFileCheckpointing: true`. It resolves with a `RewindFilesResult`.

```typescript
rewindFiles(
  userMessageId: string,
  options?: { dryRun?: boolean }
): Promise<RewindFilesResult>;
```